During code review at a solar installer, a teammate questions a line that reads `cost_row.group.actor.user_id` directly while looping over Claude Enterprise spending rows. The pattern for the Usage and Cost Analytics API in the Python SDK puts a guard first. It stores the actor, confirms that it is not `None` and that its type is `"user_actor"`, and only then reads the user ID and the amount:

```python
client = anthropic.Anthropic()

cost_rows = client.beta.organization.analytics.cost.list(
    starting_at="2026-06-01T00:00:00Z",
    actor_types=["user_actor"],
    group_by=["actor"],
    limit=1000,
)

for cost_row in cost_rows:
    actor = cost_row.group.actor
    if actor is not None and actor.type == "user_actor":
        print(f"{actor.user_id}: {cost_row.cost.amount}")
```

The pattern keeps this check even though the request already passes `actor_types=["user_actor"]`. The cost endpoint needs an Admin API key with the `read:analytics` scope, and `cost.amount` is in minor units such as cents.